**Q: I ran `/plugin marketplace add ./my-marketplace` in Claude Code and got `Path does not exist`. The folder is definitely on my disk. What am I missing?**

Claude Code resolves a relative path against your current directory, so `./my-marketplace` only works if that folder sits inside the directory you are running from. The error `Path does not exist: <path>` means nothing was found at the resolved location, and the message shows that resolved path, so read it first to see where Claude Code looked.

There are two fixes. You can run `marketplace add` again from the directory the relative path starts from, or you can pass an absolute path to the marketplace directory. A marketplace is the catalog Claude Code installs plugins from.